State updates and components travel from the backend of the email-agent demo (anthropics/claude-agent-sdk-demos) to its user interface over a WebSocket connection. The receiving side is a React frontend that holds a Component Renderer and a Component Registry. Within the demo's UI State and Components System, the backend piece responsible for this broadcasting is called WebSocketHandler.